**Same length, different cost**

Lucía, a developer at a news aggregator, estimates her Claude API spending with a shortcut: she counts characters and applies one fixed ratio. The estimate works tolerably for article summaries but comes in low for batches that are mostly long web links.

The shortcut fails because Claude usage is measured in tokens, not characters. A token is a chunk of text with a numerical ID, and character count alone doesn't settle how many chunks a string becomes. A 100-character URL costs more tokens than a 100-character sentence, so two inputs of identical length can cost different amounts.

Lucía should stop treating all text as equal in her estimator. Link-heavy batches need a higher token estimate than ordinary prose of the same length, and she should expect them to weigh more on both the API bill and the rate limit.